**What replaced the fixed token allowance for thinking?**

Setting thinking depth on Claude Sonnet 5 means pairing adaptive thinking with the effort parameter and choosing a level such as `medium`, `high` or `xhigh`. Handing the model a fixed number of thinking tokens is no longer an option on this model, and attempting it produces a 400 error. That older approach, already deprecated on Claude Sonnet 4.6 before its removal, was manual extended thinking, requested as `thinking: {type: "enabled", budget_tokens: N}`.